A test engineer compares Claude Code runs against a model her platform team published under a custom deployment name. Midway through one run a message was flagged, and the session moved to a different model by itself. For her comparison to mean anything, every turn has to stay on the deployment she picked.

Claude Code can switch models automatically after a flagged message. Version 2.1.312, dated October 27, 2026, extended those switches to model names Claude Code doesn't recognize, and custom deployment names were the example given. Her deployment therefore became eligible for a switch with that release. Setting `CLAUDE_CODE_DISABLE_REFUSAL_FALLBACK=1` turns the automatic switches off:

```bash
CLAUDE_CODE_DISABLE_REFUSAL_FALLBACK=1 claude
```

She adds the variable to the script that launches her comparison runs.